Chat and Cowork unified, the new unified Claude experience on Enterprise plans, leaves scheduled tasks and session history working after it is turned on, and nothing has to be updated or recreated. One caveat applies: scheduled tasks in the cloud may wait for approval or finish without tools set to Needs approval. Turning off Cowork for a role or the organization is a separate change, and it affects tasks on members' computers.